**A 400 error on a late result after compaction**

Sending a later result for an async tool call on the Claude Messages API returns a 400 error if you discarded the messages before a `compaction` block while that call was running at the block. To check, find the call's most recent result ahead of the block: `status: "running"` means it was unfinished there. Retain those earlier messages, including after the call completes, and later results are accepted whether or not the block holds a summary. This is the async exception to dropping history under threshold compaction, the `compact_20260112` edit.